A person in a third-party deployment of Claude Desktop who wants to check a spend limit can see it only under one condition: the Claude apps gateway that they sign in to has to report a limit. A total has its own condition, that cost estimates are on. As of v18.35363.2, released on 2026-12-04, both appeared along with a "This month" range under Settings > Usage.